An Etsy seller who wants a listing optimized for search may need its SEO checked, a clearer title, 13 tags drawn from keyword data, a better description, and the correct category and attributes. The Claude marketplace lists a plugin that covers each of those jobs. Its name is SEO Optimize Listing for Etsy.